At an insurance broker, a cloud engineer has AWS credentials in her shell, including a session token, and an ID for an agent run that she needs to inspect. The snippet a teammate sent points at `api.anthropic.com` with a bearer key, which does not match her setup.

Her company uses Claude Platform on AWS, where the beta Managed Agents endpoint Get Session is called at a regional host with a request signed using AWS SigV4:

```bash
curl https://aws-external-anthropic.$AWS_REGION.api.aws/v1/sessions/$SESSION_ID \
    -H 'anthropic-version: 2026-10-21' \
    -H 'anthropic-beta: managed-agents-2026-04-01' \
    --aws-sigv4 "aws:amz:$AWS_REGION:aws-external-anthropic" \
    --user "$AWS_ACCESS_KEY_ID:$AWS_SECRET_ACCESS_KEY" \
    -H "x-amz-security-token: $AWS_SESSION_TOKEN" \
    -H "anthropic-workspace-id: $ANTHROPIC_AWS_WORKSPACE_ID"
```

The region appears twice, in the hostname and in the signing string. Her access key pair goes to `--user`, the AWS session token to `x-amz-security-token`, and the workspace ID to the `anthropic-workspace-id` header. `SESSION_ID` names the Managed Agents session to fetch.